A research analyst has a complicated piece of work that will not fit into an afternoon, and three other projects are competing for his week. He wants to hand the job off in Slack and stop thinking about it until he is needed.

Claude Tag, Anthropic's product for tagging Claude in Slack as @Claude, can run tasks that take days. The analyst hands Claude the complex task, and Claude works on it while he moves on to his other projects.

He does not have to keep checking in, because Claude is the one that gets back in touch. According to Anthropic, it follows up, asks for input, or comes back when it is done. If the work reaches a point where his view is needed, the request for input comes from Claude.